The `onboarding` skill in Claude for Manufacturing, a plugin in the anthropics/claude-plugins-official GitHub repository, sets the plugin up for one plant on first run. It asks which ERP (orders and invoicing), CAD (design), CMMS (maintenance) and document systems the plant uses, and it tests the plugin's four supported connectors. It then takes a bulk drop of the plant's own documents so that it asks only what they don't answer, profiles the folder where exports land, and runs a time interview that includes a clock-skew check.